**Deciding which blocks a parser should read for Claude's commentary**

A parser that collects what Claude says between tool calls in the Claude API must know the model. On `claude-sonnet-5-5`, `claude-sonnet-5-6` and `claude-opus-5-6`, brief remarks come as `text`, while anything beyond a sentence or two comes as a `thinking` block. `claude-opus-5-5`, `claude-mythos-5-1`, `claude-mythos-5-2`, `claude-fable-5`, `claude-fable-5-1` and `claude-fable-5-2` also write these notes as `thinking` blocks. Models outside those nine use `text` blocks. The `thinking` form of the note is the beta feature called progress updates.